A parking-management company searches its C# billing service and its PHP customer portal for the option name it used in a Python prototype, and finds no match. The goal is to tag Claude requests with the garage operator they serve.

The tag is a Claude API user profile ID, the `uprof_` value that identifies one end customer to Anthropic. Each Anthropic tool spells the option its own way:

| Tool | Option |
| --- | --- |
| Python SDK | `user_profile_id` |
| Java SDK | `.userProfileId()` |
| PHP SDK | `userProfileID` |
| C# SDK | `UserProfileID` |
| Go SDK | `UserProfileID` |
| `ant` CLI | `--user-profile-id` |

The billing service therefore sets `UserProfileID`, and the portal sets `userProfileID`, with a lowercase first letter. Whichever spelling applies, the tool adds the same `anthropic-user-profile-id` header to the request. The value comes from the company's own record of the signed-in operator, never from the client.